A setup script that seeds a Claude Managed Agents (beta) memory store and is then run a second time will not replace the text documents (memories) from its first run. Each attempt to create at an occupied `path` fails with status `409`. To learn which memory is in the way, the script reads `conflicting_memory_id` from the error. That error is named `memory_path_conflict_error`, and it comes from `POST /v1/memory_stores/{memory_store_id}/memories`, exposed in the SDK as `memories.create`.